Every request attributed to an end customer on the Claude API carries an ID, and that ID comes from the `id` of the profile returned when the customer was registered. Registration is a single SDK call whose casing follows the language: `client.user_profiles.create(...)` in Python, `client.userProfiles.create` in TypeScript. It takes a Developer API key or a token with the `workspace:developer` scope, not an Admin API key. In Python, with `client` as the SDK client, the returned `profile` is then used like this:

```python
message = client.messages.create(
    model="claude-opus-5-6",
    max_tokens=16000,
    messages=[{"role": "user", "content": "Hello"}],
    user_profile_id=profile.id,
)
```